**`ANTHROPIC_BEDROCK_SERVICE_TIER`**

`ANTHROPIC_BEDROCK_SERVICE_TIER` is an environment variable that was added in Claude Code 2.1.122 (April 28, 2026). It selects a Bedrock service tier and takes one of three values: `default`, `flex` or `priority`. Claude Code sends the chosen value as the `X-Amzn-Bedrock-Service-Tier` header.

```
ANTHROPIC_BEDROCK_SERVICE_TIER=flex
```